**Q: Claude Code auto mode blocked an action, but the Recently blocked tab in `/permissions` doesn't show it. I thought every block ends up there?**

Not every one does. The **Recently blocked** tab lists actions that auto mode's classifier, the model that reviews actions in your place, decided to block. Sometimes the classifier delivers no verdict at all, which happens in two cases:

* A safety check separate from auto mode refuses the classifier's own request.
* The classifier's response doesn't parse.

In either case, Claude Code still blocks the action, but it leaves the action off the **Recently blocked** tab. These cases fall under the error "Auto mode cannot determine the safety of an action", and each one shows its own message.